**Get Claude Code Usage Report (Claude API, beta organization Usage Report)**

Get Claude Code Usage Report belongs to the Usage Report endpoints in the beta organization part of the Claude API. It uses the GET method on the following path:

```
GET /v1/organizations/usage_report/claude_code
```

What it retrieves is usage metrics for Claude Code users, aggregated by day. Anthropic's API reference says the endpoint enables organizations to analyze developer productivity and to build custom dashboards.